Owen, a team lead, is writing onboarding notes for testing his group's MCP servers. His draft calls every settings file "the config" and assumes that an option working in the browser works in the terminal too. New hires keep getting confused.

The MCP Inspector needs more careful wording. It treats catalog files and config files as two different things, and there are separate `--catalog` and `--config` flags. Flags are per client: the `mcp-inspector` launcher owns only the mode flag (`--web`, `--cli`, or `--tui`) and `-h` / `--help`, and the clients do not all define the same set of remaining flags. To print the CLI's full flag reference:

```bash
mcp-inspector --cli --help
```

Environment variables are a further way to configure it. For example, setting `MCP_AUTO_OPEN_ENABLED=false` stops the web client from opening its URL in the browser at launch.